A wedding-planning marketplace shares sandbox scripts with a florist network whose organization it has approved as trusted. A search turns up two of the network's credentials: an ordinary API key, and a token that the code sends to a `/v1/claude_code/routines/` URL. The developer assumes that both are treated alike.

They aren't. In the migration steps for `limited` cloud sandboxes on Claude Managed Agents (beta), an API key or access token from a trusted organization isn't counted as another organization's key, so the API key stays in place. The second credential is a Claude Code routine token, which counts as another organization's key even when its owner is trusted. Its calls have to move, and it shouldn't be tested, since a valid request starts a run.

The API key that stays is handled in a separate job, which moves its remaining calls out of the sandbox and removes it.